When Claude API calls and the playground both stop being available to an organization that pays upfront, one cause to check is an empty balance. A Claude Console organization that has spent everything it bought loses the ability to call the API or work in the playground. Adding more credits ends the interruption. The balance in question is the organization's prepaid usage credits, shown on the Billing page of the Console.